Diego, a developer advocate, has a Claude Code session open from recording a walkthrough, with the `IS_DEMO` environment variable still set. He asks for a review from inside the session and is stopped:

```text
Ultrareview did not start: "<folder>" is not trusted, and this session started without asking whether you trust it
```

Both `/ultrareview` and `/code-review ultra` can stop with this message. The folder isn't trusted, and the current session began without showing the workspace trust dialog, the prompt where a user agrees to trust a folder.

The way out is a new session. Diego starts `claude` in that folder without `IS_DEMO` set, accepts the workspace trust dialog, and runs `/ultrareview` or `/code-review ultra` in that new session.